**Reading a refusal's fields safely with the beta types in PHP**

PHP code that reads the fields of a refusal from the beta types can no longer assume that the stop information always describes a refusal. It may describe something else, such as `schema_enforcement_failed`, so a type check has to come first. The cause was a change to `stop_details`, which became a union of several types in the beta types of the Anthropic PHP SDK with version 1.25.0 on 2026-12-22, the same release that added `schema_enforcement_failed` to it.